The internal-investigation skill in Anthropic's employment-legal plugin, part of the claude-for-legal repository, states: "Marking does not create privilege." The work-product header it places on outputs reflects the intended protection and is important to include, but it does not itself establish privilege. According to the skill, whether an output is actually privileged depends on whether the investigation is attorney-directed, the purpose for which documents are created, and how they are subsequently used or disclosed.